# How to Get Zoom Meeting SDK Web Resources Loading, and Loading Quickly

These steps follow the Meeting SDK Web troubleshooting guide of the partner-built Zoom plugin in the `anthropics/knowledge-work-plugins` repository.

**1. Clear CORS blocks.** If SDK resources are reported as "Blocked by CORS policy", there are two solutions. One points the SDK at a helper page:

```javascript
ZoomMtg.init({
  helper: './helper.html',
  // ...
});
```

The other configures Content-Security-Policy (CSP) headers that allow Zoom's origins:

```
Content-Security-Policy: 
  script-src 'self' 'unsafe-inline' 'unsafe-eval' https://zoom.us *.zoom.us blob:;
  connect-src 'self' https://zoom.us https://*.zoom.us wss://*.zoom.us;
```

**2. Let WebAssembly through.** The message "Failed to load WebAssembly module" means the CSP is blocking the WASM (WebAssembly) files. Add either `wasm-unsafe-eval` or `unsafe-eval` to `script-src`:

```
script-src 'self' 'wasm-unsafe-eval' ...
```

**3. Preload before the click.** Failing to preload WASM is one listed cause of slow join time. Make these two calls early, before the user clicks join:

```javascript
ZoomMtg.preLoadWasm();
ZoomMtg.prepareWebSDK();
```

**4. Cut network latency.** Serve users in China from the China CDN, or self-host the SDK assets with `assetPath`.

**5. Shrink the bundle.** A large bundle is the third listed cause of slow joins. Use code splitting, and lazy load the SDK.